# Check Your Understanding: Planning Memory for a Multi-Team Agent

Each scenario concerns memory stores in Claude Managed Agents, a public beta feature that keeps small text documents available across sessions. Answer before reading the solution.

**1. Forty engineering teams want the same code-review agent, each with its own remembered conventions. How many agent configs are needed?**

One. Create a store per team, and when a team's session is created, list that team's store in `resources[]`. The agent config is shared and the memory is separate. Per-user and per-project memory follow the same plan.

**2. Do forty stores break the platform's session limit?**

No. The limit of 8 counts the stores attached to one session. A session that mounts only its own team's store uses one of the eight.

**3. A manager asks for one session that mounts the stores of twelve teams for comparison. Is that possible?**

Not in a single session, since twelve is over the maximum of 8.

**4. Which memory-specific tool lets the agent look up a team's naming convention?**

None exists. The store is a directory at `/mnt/memory/<store-name>/` in the session container, handled with `bash`, `read`, `write`, `edit`, `glob` and `grep`. A `grep` across that directory is a memory search.

**5. One team runs a `self_hosted` environment with the `ant` CLI worker. Will its store be mounted?**

No. That worker does not mount stores. The team needs the SDK worker, `EnvironmentWorker`, which downloads each attached store and keeps it in sync. It is available in Python, TypeScript and Go.

**6. Another team is self-hosted on Claude Platform on AWS. Does switching workers help?**

It does not. Memory stores are unavailable on self-hosted environments there, and likewise on Claude Models on Google Cloud (Anthropic managed).